**What does `inferenceGatewayOidc` actually do? And if users already signed in through our tenant, does the gateway need to validate much?**

In Claude Desktop on third-party (3P), `inferenceGatewayOidc` is an object (since 1.6889.0) that defines an external OpenID Connect identity provider for gateway sign-in. It is used with `inferenceCredentialKind` set to `interactive`. The app sends the user's token from that issuer to your LLM gateway as the Bearer credential.

A successful tenant sign-in is not enough validation. The gateway must check the token's audience (the `aud` claim), otherwise it accepts any token from your tenant.

The key is deprecated in favor of `inferenceIdpOidc` with `inferenceCredentialKind: "external-idp"`, once every desktop reads those. It keeps working, and no end date has been set.